The candidate patterns in the Default Attack Surface Reduction stage of Anthropic's Claude Security plugin include experimental or complex code reachable without explicit enablement, especially cryptographic parsing and verification of attacker-supplied material. Legacy client protocols that ship enabled but that no default workflow uses are another pattern. A third is wrong-mode code, meaning code for a mode the install is not in. Examples are multi-tenant signup and activation paths on a single-tenant install, or installer and setup UI still reachable after installation.